**Our turns run long and often pause. If the third request of a turn has trouble, will it fall back to another model the way the first one could?**

Not when the Claude SDK is resuming automatically. Under automatic resuming for Resumable Messages (beta), only the first request of a turn can fall back on the server, so the later resuming requests don't get that option.

Reaching for the SDK's fallback middleware won't fill the gap. It returns an error for a request that enables Resumable Messages, and automatic resuming doesn't work with it. The mechanism to use is server-side fallback, where it is available, with the first-request limit factored into your plan.